**Design note: widening Claude's autonomy in a new Claude Tag channel**

*Context.* Our team has added Claude Tag, which lets us tag Claude in Slack, to a new channel. This note sets out how much Claude decides alone and how that changes.

*Start narrow.* At first we check everything Claude produces in the channel. As its output holds up under review across several tasks, we widen two things: what it closes on its own, and which decisions it makes without checking in.

*State the decision boundary in each task.* A task names the decisions that belong to Claude and the ones that it must bring to us before acting:

```text
@Claude update the retry logic the way this thread decided. Handle test failures and lint yourself. Come back to me before changing any public interface, and for anything you're not sure is in scope.
```

If we skip this, Claude judges case by case. One risk is a change that we wanted to see first. The opposite risk is a task that mostly sits waiting for our replies.

*Enforce what must come back.* These instructions steer Claude, but they don't restrict it from deciding on its own. Any decision that has to reach a person also gets an enforced control, such as branch protection for merges.

*Write down channel conventions.* Claude adapts to instructions and does not guess them, so we tell it how to behave and ask it to remember:

```text
@Claude remember for this channel: always format reports as a table, and ask before posting anything longer than a screen.
```

We verify what stuck by asking Claude what it remembers about the channel.